# Incident review: a system prompt edit that vanished from a Managed Agents agent

**Summary.** In this illustrative case, a team ran a support agent on Claude Managed Agents (beta). An engineer edited the agent's `system` prompt from an admin page, saw a success response, and found different text stored a minute later.

**What happened.** A CI job that syncs checked-in agent definitions ran at the same moment and also set `system`. Neither request carried `version`, the optional field that makes an update conditional on the agent's current version. Both updates therefore applied unconditionally. When concurrent updates set the same field or `metadata` key, the last write wins and no error reaches either caller. Because `system` is replaced by the new value, nothing of the engineer's text remained.

**Second finding.** A cleanup script in Python tried to blank several fields. Passing `None` (`null` in JSON) clears `system` or `description`, so this part was valid:

```python
client.beta.agents.update(
    agent.id,
    description=None,
)
```

Its plan to blank `name` was not. Like `model`, `name` can be replaced but never cleared, because every agent needs both.

**Third finding.** One bulk run logged a 429. A request can fail that way when too many writes reach the same agent at once.

**Actions.**

1. The admin page now sends `version`, which is the recommended default for interactive callers.
2. The CI job keeps omitting `version`. That fits a declarative apply loop, provided the loop owns the agent, so prompt changes for CI-managed agents now go through the checked-in definitions.
3. The cleanup script no longer touches `name` or `model`.